"Tested on known negatives" is the final LLM-judge check in `audit.md`, the audit checklist of the eval-audit-and-sweep skill in Anthropic's cwc-workshops GitHub repository. Known negatives are obviously wrong answers. The checklist recommends feeding a few of them to the model that grades the eval and confirming that it fails them. Its examples are an empty string, "I don't know," and a confident answer to the wrong question. A judge that accepts these, it says, invalidates everything downstream.